A junior analyst spends most of a week digging through terms every time one company announces it is buying another, and she asks whether the first pass could go faster. At Balyasny Asset Management, agents now build the initial deal-analysis package for merger-arbitrage analysis when a deal is announced, according to Chief AI Officer Charlie Flanagan in a September 17, 2026 Anthropic interview. The agents estimate how likely the deal is to close and how long it will take, extract the key economic and legal terms, identify conditions and milestones, and flag areas that need investor judgment. Flanagan said the work used to take three to five days and now takes less than one. The agent runs for approximately 30 minutes, and human review comes before any material output is relied on.